Diego has a record of an employee's earlier ask for a connector and wants to check whether that connector is now off limits for requests. He tried putting the connector's name in the URL and is unsure what belongs there.

The Claude API's Get Connector Request Block endpoint, which retrieves the block that stops members from asking for one directory connector, takes a path parameter called `directory_connector_id`. It is a string: the ID of the connector's listing in the connector directory, prefixed `mcpd_`. The same ID appears as `directory_connector.id` on Connector Requests and on Connector Request Blocks, so Diego can copy it from the Connector Request into `GET /v1/organizations/connector_request_blocks/{directory_connector_id}`.

The call needs `anthropic-beta: ce-connectors-2026-09-16`. This beta is for Claude Enterprise organizations only, not Claude Platform (Claude Console) organizations or those with HIPAA readiness enabled.